Usage of a live-updating feature is growing, and the backend engineer responsible for it wants to know how another company kept AI features fast and available. LaunchNotes, which runs Claude in Amazon Bedrock on Amazon Web Services (AWS), described its experience in Anthropic's case study. CEO Tyler Davis said, "Bedrock has enabled deeper integrations with our database and search infrastructure allowing us to scale real-time updates more efficiently." On uptime, he credited cross-region inference, meaning model requests served across more than one region: "Cross-region inference has allowed us to maintain true high availability." Davis added that LaunchNotes teams had been building systems in AWS for years, and that Bedrock lets them build with these new capabilities with confidence.